To block an action in Claude Code in every case, an administrator should put it in `permissions.deny`, according to the HIPAA settings example README, because a `soft_deny` entry in the auto mode rules can be overridden by a developer's `allow` entry. Keeping the built-in auto mode entries from being replaced is a separate job, done by pinning `"$defaults"` in `environment`, `soft_deny`, and `hard_deny` so that whatever a developer lists is added to the built-ins. The example file that applies this pin is `settings-hipaa.json` in the anthropics/claude-code repository.